**Q: I'm jumping from 0.2.0 of the Anthropic C# SDK to 10.0.1. What's going to break?**

Version 10.0.1 of the Anthropic C# SDK, released on 2025-11-18, made four breaking changes:

1. It used `DateTimeOffset` in place of `DateTime`.
2. It flattened the service namespaces.
3. It gave some types improved names.
4. It began interpreting null as omitted in some properties.

Check your date and time handling, your references to service namespaces, and your references to SDK type names. Also look at places where your code sets a property to null. In some properties, 10.0.1 treated a null value as if the property had been omitted. That rule applied to some properties rather than all of them.